When a Model Context Protocol (MCP) message is sent with the expectation of an answer, it carries an `id` of type `RequestId` alongside the string `method` and the literal `jsonrpc: "2.0"`. Arguments, if there are any, go in `params`, which may be omitted and is typed `{ [key: string]: any }`. In the MCP schema dated 2026-07-28, this response-expecting shape is the `JSONRPCRequest` interface.

```typescript
interface JSONRPCRequest {
  method: string;                   // required
  params?: { [key: string]: any };  // optional
  jsonrpc: "2.0";                   // required
  id: RequestId;                    // required
}
```